Priya runs a small agency that builds plugins for accountants, and she keeps a dozen of them in one GitHub repository, each in its own folder. She sets aside an afternoon to get them all listed, and partway through the site stops accepting new entries.

She has reached the submission cap in the developer portal for Anthropic's directory, at claude.ai/directory/manage. Each plugin folder is its own submission, and an organization can create up to 10 submissions in any 24-hour period. At the cap, the portal shows **Daily submission limit reached**.

The limit belongs to the organization, so a colleague's submissions share it with hers. Saved drafts and withdrawn submissions count too. If Priya saved two drafts and withdrew one submission earlier that day, only seven of the 10 remain, and the other folders have to wait until the 24-hour count drops below 10.